**Sorting Managed Agents tasks between application code and the CLI**

Starting a session with a stored agent ID is application work in Claude Managed Agents, and a Ruby service does it through `client.beta.sessions.create`. Changing an agent's definition or adding an environment is a different kind of task, and the recommended arrangement hands it to the command line. The session side is called the data plane and belongs to the developer's code. The create-and-update side is called the control plane and belongs to the `ant` CLI.